**Checking Claude Code hooks before deployment**

A developer writing hooks, the event-driven automation in a Claude Code plugin, may want three checks: whether hooks.json has a valid structure, how a hook behaves on sample input before it is deployed, and whether the script follows best practices. One command exists for each, in that order:

```bash
./validate-hook-schema.sh hooks/hooks.json
./test-hook.sh my-hook.sh test-input.json
./hook-linter.sh my-hook.sh
```

The tester takes two arguments, the hook script and a JSON input file, while the validator and the linter take one file each. All three scripts come with the hook-development skill of the plugin-dev (Plugin Development Toolkit) plugin.